"The file is clean, so we're good to go," writes the developer of a moving company's crew-scheduling assistant after reading `docker-compose.yaml` line by line. It lists only `setup`, `mcp-proxy` and `tunnel-client`, and has no `name`, `networks`, `ports`, `container_name` or named volume.

He has covered two of the four conditions for a no-gap Docker Compose change to a Claude Enterprise MCP tunnel, the procedure that starts a second Compose project before stopping the first. The remaining two aren't about the file's contents:

1. The tunnel must be below its tunnel client limit.
2. The MCP servers must not use the first project's Docker network. The new project receives its own network.

He confirms both before starting. If the tunnel is already at its limit, or the scheduling server sits on the first project's network, the change gets deployed with a gap.